Relying on a single structure predictor passes that program's blind spots on to every binder design it approves. To avoid this, a good design run keeps only designs that cleared two or more predictors and also passed a check that those predictors agree on the pose. The results are reported separately for every design and every predictor. This requirement appears in the Binder Gauntlet guide in Anthropic's `anthropics/life-sciences` repository, in its summary of the `binder-gauntlet` skill's `rubric.md`.